A neighborhood newsletter builder drops Claude's reply into an HTML template that expects one plain string. Having switched its calls to `client.messages.create()` for 1.x of the `anthropic` Python SDK, the developer finds no single field holding the answer.

Text Completions, removed in 1.x, put the output in `completion.completion`. A Messages response instead carries `message.content`, made of blocks that each have a `type`. The equivalent string comes from keeping the blocks whose type is `"text"` and joining their `text` values:

```python
message = client.messages.create(
    model="claude-opus-5-6",
    max_tokens=256,
    messages=[{"role": "user", "content": "Write a short notice about the street fair."}],
)
article = "".join(b.text for b in message.content if b.type == "text")
```

The variable `article` can go wherever the template previously received `completion.completion`.